**Q: I keep hearing that you can hook Claude up to Retool. Is that an actual thing in the Claude marketplace, and how is it described there?**

Yes. Retool is listed as a plugin in the Claude marketplace, at claude.com/marketplace/plugins/retool. The listing's tagline is "Build production apps and manage Retool with AI agents." The page has an "Add to Claude" link, which opens in a new tab. Below that, the listing says the plugin connects Claude directly to your Retool workspace, and it names the tools that come with the plugin, such as `retool_generate_react_app` and `retool_list_users`.